A graduate student writing a paper on household labor needs to know who organizes the people who care for children, clean homes and look after older adults, and how large that group is. One answer is the National Domestic Workers Alliance (NDWA), which works for the respect, recognition, and rights of nannies, house cleaners, and home care workers. Anthropic's case study on NDWA says the organization was founded 19 years before the study was written. It has built a community of roughly 400,000 workers. That community sits within a larger workforce that the Economic Policy Institute estimates at 2.2 million people, most of them women and many of them immigrants. The student should cite the two numbers separately: 400,000 describes NDWA's own community, and 2.2 million is the institute's estimate of the whole workforce.